High-profile breaches showed the limits of perimeter-based security, and that exposure pushed the industry to reconsider the assumptions its security had been founded on. This is the explanation that Anthropic's guide on Zero Trust for AI agents gives for how an idea first formalized in 1994 picked up real momentum. The idea in question is Zero Trust, the framework that replaces the perimeter model by verifying everything and assuming that a breach has already occurred.